Shippo's connector for Claude does more than compare rates and buy labels. Its Claude marketplace listing says it can handle customs for international orders, schedule pickups, generate manifests, and run batch shipments. Shippo is multi-carrier shipping software that links businesses to carriers around the world from one API, and the connector performs each of these four tasks against the Shippo account of the person using it.